Client tools and server tools on the Claude API report errors through different channels. A client tool is one your application executes, so when it fails your code replies with a `tool_result` block whose `is_error` field is `true`. A server tool, such as web search, is run internally by Claude. You send no `is_error` result for it, since the API writes the error into that tool's own result block.

```json
{
  "role": "user",
  "content": [
    {
      "type": "tool_result",
      "tool_use_id": "toolu_01A09q90qw90lq917835lq9",
      "content": "ConnectionError: the weather service API is not available (HTTP 500)",
      "is_error": true
    }
  ]
}
```